Which audiobooks are available differs from one region to another, and a user who is not in the United States may find that results send them on to their local marketplace. Both cautions appear in the listing for the Audible connector, which the Claude marketplace offers for getting audiobook recommendations and previews. The listing words the first point as "Audiobook availability varies by region."